Two engineers at a chip design company disagree. One wants their Claude Opus 4.8 coding agent, which writes test benches all day, at the very highest setting. The other wants that setting only for the occasional brutal timing puzzle.

The setting in dispute is the effort parameter, which trades capability against token spend, and its top two levels on Claude Opus 4.8 serve different purposes. `xhigh`, short for extra high, is the best setting for most coding and agentic use cases, which covers the test bench agent. `max` can deliver performance gains in some use cases, but its increased token usage might show diminishing returns, and it can sometimes be prone to overthinking.

The second engineer has the better plan: run the everyday agent at `xhigh`, and test `max` on the intelligence-demanding timing puzzles to see whether it helps there.